A department changes its name, and its Claude Enterprise (claude.ai) group should match. The Admin API renames it with `POST /v1/organizations/rbac_groups/{rbac_group_id}`. Setting up a fresh group uses `POST /v1/organizations/rbac_groups`, and retiring one uses `DELETE /v1/organizations/rbac_groups/{rbac_group_id}`. Looking at groups and their attached custom roles with `GET` takes `read:rbac_groups`, but that scope does not authorize these three changes, which require `write:rbac_groups`.